**Uploading a Plugin under a name already in use**

A Plugin's `name` must be unique within its plugin marketplace. If an upload to `POST /v1/organizations/plugins` has a manifest named `code-review-helper` and the marketplace already holds that name, Create Plugin refuses it with HTTP 409. To find the Plugin holding the name, read `details.plugin_id`, and handle the case where that field is missing, since it is not always present. The value at `error.details.error_code` is `plugin_name_taken`. This applies to Claude Enterprise organizations, the only ones with the Plugins API; Claude Platform (Claude Console) organizations and those with HIPAA readiness enabled are excluded.